**Does Foundry hosting change which Claude models take a thinking budget?**

*I thought hosted on Azure versus hosted on Anthropic was an infrastructure detail with no effect on features.*

For extended thinking, the legacy Messages API mode driven by `budget_tokens`, the hosting choice determines your model options on Microsoft Foundry:

| Model | Hosted on Azure | Hosted on Anthropic |
| --- | --- | --- |
| Claude Haiku 4.5 | Available | Available |
| Claude Opus 4.5 | Not listed | Available |
| Claude Opus 4.6 | Not listed | Deprecated |
| Claude Sonnet 4.6 | Not listed | Deprecated |

A budgeted workload on Claude Haiku 4.5 fits either option. One on Claude Opus 4.5, or existing code on the 4.6 models, belongs on the Anthropic-hosted option. Claude Mythos Preview isn't listed for extended thinking under either hosting.